# True or false: how the Anthropic Ruby SDK handles failed requests

Decide on each statement about the Anthropic Ruby SDK (the `anthropic` gem for the Claude API) before reading its answer.

**1. "Network failures and HTTP error responses belong to unrelated exception families."**
False. Being unable to connect to the API raises a subclass of `Anthropic::Errors::APIError`, and so does any 4xx or 5xx response.

**2. "With default settings, one call can be attempted three times."**
True. The SDK allows up to two retries after the first attempt.

**3. "Every 4xx status is retried."**
False. Among 4xx codes, the retry list holds 408 Request Timeout, 409 Conflict and 429 Too Many Requests. Connection errors, timeouts and 5xx server errors complete the list.

**4. "The status code always has the last word on retrying."**
False. When a response carries an `x-should-retry` header, whose value is `true` or `false`, the SDK obeys the header in place of the status. A 503 marked `false` is therefore not retried.

**5. "The pause between attempts is always exponential backoff."**
False. A `retry-after` header, when the response has one, sets the length of the wait. The short exponential backoff covers the remaining cases.

**6. "The HTTP transport comes from Ruby's standard library."**
True. Requests travel over `net/http`, and the `connection_pool` gem supplies connection pooling.